**Interview question with a model answer: reaching another company's tools from Claude**

*The question.* "You're building on the Claude API. A customer wants your assistant to work with a service that a different company hosts. What feature would you look at, and what would worry you?"

*A strong answer.* "I'd check whether that company runs a remote MCP server. These servers make services and tools accessible remotely using the MCP protocol, which adds to the capabilities available to me as a developer and to the people using my product. Several companies have deployed them. If this one has, I can connect Claude to it with the Anthropic MCP connector API. My concern would be trust. It's a third party's server, so I'd review its security practices and terms first, and I'd connect only if I trusted it."

*The follow-up.* "Suppose the server appears among the examples in Anthropic's documentation. Does that settle it?"

*A strong answer.* "No. The listed examples are designed to work with the Claude API, which is a statement about what they were built for. They are still third-party services. Anthropic doesn't own them, operate them or endorse them, so I'd run the same review on a listed server as on any other."

*What the interviewer listens for.*

- The candidate names the MCP connector API as the way to connect.
- The candidate says that companies deploy these servers.
- The candidate keeps "designed to work with the Claude API" separate from "endorsed by Anthropic".
- The candidate brings up the security and terms review without being prompted.